**One of my desktop tools returns a long string that includes directory names from my machine. Does Claude get all of it, unfiltered?**

Claude gets it unfiltered, up to a limit. With the computer toolset (beta, Claude Python and TypeScript SDKs), the text that a tool returns and a tool's error text both reach Claude, and each is cut at 4,096 characters. The SDK hides local paths in neither one, so your directory names go through as written.

For returned text, include only what you want Claude to read. For failures, catch exceptions inside each tool method and raise `ToolError` with a message that you wrote. In TypeScript, throw `ToolError` in the same place. Claude then reads your wording in place of a raw exception message that may contain a path.